A recipe site's admin page needs a Cancel button for a bulk nutrition-labeling job, and the developer looks for an event that kills the job or one of its helpers. The job is a workflow run in Claude Managed Agents (beta), a program written by the agent whose agents work in session threads.

No event that the client sends ends a run. The client also can't stop one of the run's threads by its ID, or archive such a thread while its run is open. The button should send a `user.message` asking the agent to stop its runs; a stopped run ends with `result` `{"type": "stopped"}`. Archiving the session can end runs too: an archive that succeeds ends each open run that way, though the request might return 400 while a run is open.